A greeting card startup wants a small .NET prototype that asks Claude for a short poem and receives it as a stream. The developer knows what to ask but not how to describe the request in C#.

In the Claude API C# SDK, the request is a `MessageCreateParams` object. A working streaming request sets three properties: `Model` is `"claude-opus-5-6"`, `MaxTokens` is `64000`, and `Messages` is a collection holding one `UserMessageParam` whose `Content` is the prompt. The object is then passed to `client.Messages.CreateStreaming`.

```csharp
var parameters = new MessageCreateParams
{
    Model = "claude-opus-5-6",
    MaxTokens = 64000,
    Messages = [new UserMessageParam { Content = "Write a haiku" }]
};

Message message = await client.Messages.CreateStreaming(parameters).Aggregate();
```

The last line uses `Aggregate()`, which suits a prototype that needs only the finished `Message`. To handle events as they arrive, the developer would iterate the stream with `await foreach` instead.